**Pulumi and Fly put their program files right next to their tokens. Doesn't the srt Windows profile exclusion list block those whole folders?**

It doesn't. When a tool installs itself beside its token file, Anthropic Sandbox Runtime (srt), in its Windows (alpha) profile read grant, excludes only the file: `.pulumi\credentials.json` for Pulumi and `.fly\config.yml` for Fly. These sit on a longer list of token files and directories that are never granted and are denied to the sandbox group. That list includes `%LOCALAPPDATA%\github-copilot` and `.config\github-copilot`, `.config\doctl` and `%APPDATA%\doctl`, `.gem\credentials`, `.pgpass`, Composer's `auth.json` (in `%APPDATA%\Composer` and `.composer`), `.databrickscfg`, `.boto`, `.s3cfg`, `.kaggle`, `.oci`, `.railway` and `.supabase`.